**`Box` element in Claude Code mods**

`Box` is a flex container that arranges its children in a row or a column, and it is available everywhere a mod draws. Its layout props include `flexDirection`, `borderStyle`, `width`, and `overflowX`, the last of which requires Claude Code v2.1.326 or later. Spacing props such as `columnGap` and `padding` accept a number or a step name from `'xs'` to `'xl'`. Step names need v2.1.299 or later, and a tree using one doesn't draw on an earlier release.

```javascript
Box({
  flexDirection: 'row',
  columnGap: 2,
  children: [Text({ children: ['One'] }), Text({ children: ['Two'] })],
})
```